An executive director's assistant spends every Monday gathering news on crops, the economy and new rules so that her boss does not walk into meetings out of date. She wonders whether another nonprofit has set up something standing for this job. Mid-Ohio Food Collective, Ohio's largest food bank, has done so, according to Anthropic's customer case study. It keeps its leadership current through a recurring research environment built on the Claude Developer Platform. The environment covers four kinds of trends: agricultural, economic, regulatory and environmental. The organization works amid shifting conditions, including a shrinking flow of surplus food from grocers, changes to SNAP, and disruptions to federal and state funding in its central and eastern Ohio service area.